**Code review: setup script for browser tests in a Claude Managed Agents cloud sandbox**

This script was submitted for an agent in a `cloud` environment of Claude Managed Agents (beta). The test suite targets Node.js 24.

```bash
npm install playwright@latest
export PLAYWRIGHT_BROWSERS_PATH=/tmp/browsers
node run-tests.js
```

**Line 1: remove.** Playwright, the browser automation library, comes pre-installed for Node.js and for Python's `python3` interpreter. Installing a different version makes it search for a browser build that is absent from the sandbox.

**Line 2: remove.** `PLAYWRIGHT_BROWSERS_PATH` already points to `/opt/pw-browsers`, which lets the bundled packages discover Chromium on their own. The browser sits at `/opt/pw-browsers/chromium` and is not on `PATH`.

**Line 3: wrong runtime.** Without a switch, `node` is Node.js 22. Version 24 is installed and takes one `source` command to activate in the current shell. The package managers npm, Yarn, pnpm and Bun are all present for the project's other dependencies.

Revised script:

```bash
source use-node-24
node run-tests.js
```

**Browser coverage.** Keep the suite on Chromium, since the sandbox has neither Firefox nor WebKit.

**Artifacts.** Post-processing of test output needs no extra installs. ImageMagick (`convert`, `identify`) manipulates screenshots, `ffmpeg` handles video, and `tesseract` reads English text from images. For reports, the sandbox offers `pandoc`, headless LibreOffice, TeX Live (`pdflatex`, `xelatex`, `latexmk`), `qpdf` and the Poppler utilities `pdftotext` and `pdftoppm`.